The "Fast Decision Tree" in the Zoom plugin's webhooks runbook, found in Anthropic's knowledge-work-plugins repository, maps three Zoom webhook symptoms to their causes. No events received points to an unreachable endpoint or a wrong subscription. A 401 invalid signature points to a raw body mismatch or a secret mismatch. Duplicate events point to missing idempotency (handlers that are not safe to re-run) or delayed responses.